Four elements of the payroll run sheet make it into the version that an owner reads in conversation: the totals block, the variance line, the cash line and the count of flags. Anthropic's payroll-prep skill, in the Small Business plugin, calls this output the chat summary. It is listed alongside two other formats, the XLSX run sheet and the manual-entry sheet.